Anton's scripts talk to his company's own GitHub host, and he selects it by exporting `GH_HOST`. In a Claude Code cloud session, a `gh api` call that relied on that variable was suddenly refused.

This follows from a change in Claude Code 2.1.290, released on October 5, 2026. The built-in `gh api` in cloud sessions began refusing a host other than github.com when that host is set in `GH_HOST` or `GH_REPO`. Other hosts are still reachable, but they have to be named in the command, either with `--hostname` or with a full URL:

```
gh api --hostname github.example.com repos/acme/site
```

Anton updates his scripts to pass the host this way. He should also expect extra output, because stderr notes requests made to other hosts. The change concerns the built-in `gh api` in cloud sessions.